After finding a failure or a trend in a Dagster+ deployment, a user often has a next step in mind, such as rerunning work, launching new work, materializing an asset or setting up an alert policy. Each of these steps can be taken directly from a conversation with Claude. The plugin that makes this possible is Dagster+ MCP, listed in the Claude marketplace.